**Q: Zoom redirected to my callback with a `code` in the URL. How do I turn it into a token?**

POST it to `https://zoom.us/oauth/token`. According to the authentication-flows guide in the partner-built Zoom plugin (Anthropic's knowledge-work-plugins repository), the request carries an `Authorization: Basic` header containing `CLIENT_ID:CLIENT_SECRET` encoded in base64, plus `Content-Type: application/x-www-form-urlencoded`. The body sets `grant_type=authorization_code`, passes the authorization code as `code`, and names your app's callback URL as `redirect_uri`. This is the exchange step of Zoom User OAuth, the Authorization Code flow:

```bash
curl -X POST "https://zoom.us/oauth/token" \
  -H "Authorization: Basic $(echo -n 'CLIENT_ID:CLIENT_SECRET' | base64)" \
  -H "Content-Type: application/x-www-form-urlencoded" \
  -d "grant_type=authorization_code&code=AUTH_CODE&redirect_uri=https://yourapp.com/callback"
```